**Copy the signing secret when the Console shows it**

You see an endpoint's signing secret a single time in the Claude Console, when the endpoint is created or its secret is replaced, so store it then. Console management of organization webhooks, a Claude API beta feature, requires the `admin` organization role and covers endpoints for two groups of events: encryption keys and customer-owned storage. It can stand in for the Admin API in those cases. Find it on the **Organization** tab of the Webhooks page, at platform.claude.com/settings/webhooks.